**There are two `type` keys in the content block for an uploaded file and I mix them up. Which one changes between a PDF and a picture in Ruby?**

The outer one. When a Ruby Messages API request refers to something stored with the Claude Files API, the inner `source` is `{ type: "file", file_id: file.id }` in both cases, with `file` being the object returned by `client.files.upload`. The `type` of the enclosing content block says what kind of thing it is: `"document"` for a document such as a PDF, and `"image"` for an image.

```ruby
# PDF
{ type: "document", source: { type: "file", file_id: file.id } }

# Image
{ type: "image", source: { type: "file", file_id: file.id } }
```

Uploading through `client.files` with no beta header requires Anthropic Ruby SDK 1.64.0 or later.